A bootcamp student installs Claude Code with npm 12, types `claude`, and gets an error instead of a prompt. Her setup script also stops, and she isn't sure what the failure means.

One cause is that npm skipped Claude Code's install script. Claude Code 2.1.346 improved this case for npm 12 installs. When npm skips the script, the error now gives the command that fixes it, and `claude` exits with status 126. She should read the error and run the command it shows. Her setup script can also look for status 126.

Claude Code's README marks installation via npm as deprecated. On macOS or Linux, its recommended method is:

```bash
curl -fsSL https://claude.ai/install.sh | bash
```